**How the Plugins API answers a bad `plugin_id`**

The `plugin_id` path parameter, as in `GET /v1/organizations/plugins/{plugin_id}`, selects one plugin in the Claude Enterprise Plugins API. It must carry the `plugin_` prefix, for example `plugin_01Hq3vX8kZcN2mB7pR4tY9wL`. Without that prefix, the API returns `400`. With the prefix in place, an ID that is not part of your organization's plugin inventory returns `404` instead.